**Annotated configuration: the `agent_identity` block, line by line**

The settings file of a self-hosted Claude Managed Agents server turns on agent identity with a section like this one:

```yaml
agent_identity:
  issuer: https://agents.example.com
  key_file: /run/cma-server/agent-identity/signing-key.pem
  direct:
    audiences:
      - audience: https://mcp-gateway.example.com
        urls:
          - https://mcp-gateway.example.com
```

The server can then sign a short-lived JSON Web Token (JWT) naming an agent and send it with the agent's MCP calls. A receiver, meaning an MCP server or gateway, validates the JWT with your published public keys.

**`issuer`** is the URL where those keys live. This command produces the files, writing them to `issuer-files/.well-known/`:

```bash
CMA_AGENT_IDENTITY__ISSUER=https://agents.example.com \
CMA_AGENT_IDENTITY__KEY_FILE=./agent-identity/signing-key.pem \
  ./cma-server export-issuer -out issuer-files
```

Host `issuer-files` at the root of `agents.example.com` as `application/json`.

**`key_file`** is the path of the signing key for the running server. It differs from the relative path passed to the export command.

**`audience`** identifies a single receiver, written as an `https://` URL.

**`urls`** lists URL prefixes. MCP servers under those prefixes can receive a token for that audience.

One related edit sits outside the block: the receiver's hostname, here `mcp-gateway.example.com`, has to be listed in `mcp.allowed_hostnames`.

To put the first-time setup into effect in the Compose stack, go to the Compose file's directory and run `docker compose up -d` rather than restarting. Kubernetes deployments, and any change limited to the settings or key files, follow the procedure for applying a change to the settings file.

Before an agent begins sending tokens, have the gateway accept them. Otherwise the agent's calls can fail.